Calling Claude Platform on AWS from Rust begins with the `anthropic` crate and its `aws` feature (`cargo add anthropic --features aws`), plus Tokio (`cargo add tokio --features macros,rt-multi-thread`). Then choose credentials. A named AWS profile maps to `Auth::Profile`, an access key and secret map to `Auth::provider()` together with `aws_credential_types::Credentials`, and an API key maps to `Auth::ApiKey`. The first two sign requests with AWS Signature Version 4 (SigV4). Set the region through `.region()`. The client these settings configure is `aws::Client`, which is in beta.